# Worked example: reading one user's afternoon in the Compliance API feed

Suppose that a user signs in by magic link (a sign-in link sent by email), changes some integrations and signs out. A query to `GET /v1/compliance/activities` in the Compliance API returns activities that, arranged by time, read as follows.

| Step | `type` | `integration_type` |
|---|---|---|
| 1 | `magic_link_login_initiated` | |
| 2 | `magic_link_login_failed` | |
| 3 | `magic_link_login_initiated` | |
| 4 | `magic_link_login_succeeded` | |
| 5 | `integration_user_connected` | "github" |
| 6 | `integration_user_connected` | "mcp" |
| 7 | `integration_user_disconnected` | "slack" |
| 8 | `user_logged_out` | |

**Steps 1 to 4.** The user asked for a magic link email, and a sign-in attempt failed. After a second request for the email, the user signed in successfully. These rows use all three magic link types: initiated, failed and succeeded.

**Steps 5 to 7.** The user connected two integrations and disconnected a third. The kind of integration appears in `integration_type`, where "gdrive" is another example value. The field is filled in on all three rows here, but it is optional and nullable.

**Step 6 in detail.** The value "mcp" denotes a remote MCP (Model Context Protocol) server. To learn which server it was, read `mcp_server_id` for its ID and `mcp_server_name` for its display name. Both are optional, and `integration_user_disconnected` offers the same two fields when a remote MCP server is disconnected.

**Step 8.** The `UserLoggedOut` object shows that the user signed out. This one activity type is used for leaving a single session and for leaving all sessions.